A memory store's `name` and `description` belong to the store itself, yet a particular Claude Managed Agents session may call for extra direction, for example "Check before starting any task." Memory stores (public beta) are collections of text documents that last across sessions. Guidance meant for just one session is supplied at attachment time, supplements the store's own name and description, and is limited to 4,096 characters. The place for it is the `instructions` field of the `memory_store` entry in `resources[]`.